`bedrock-mantle:bearerTokenType` and `bedrock:bearerTokenType` are the IAM condition keys used to block long-term bearer tokens (Amazon Bedrock API keys) that call Claude. Each key belongs to one endpoint and pairs with one action. For the `bedrock-mantle` endpoint, deny `bedrock-mantle:CallWithBearerToken` with a condition on `bedrock-mantle:bearerTokenType`. For the `bedrock-runtime` endpoint, deny `bedrock:CallWithBearerToken` with a condition on `bedrock:bearerTokenType`. In both statements the key must equal `LONG_TERM`. A token works on both endpoints, so the policy needs both pairs.